# Design note: owning signature verification for Claude Tag tokens

**Context.** Our internal service will accept calls from Claude through Claude Tag's Federated agent access, where each call carries a signed identity token in JSON Web Token (JWT) form.

**Options.** Four kinds of destination exist. For an AWS role, the token's values are pinned in a trust policy. For a Google Cloud identity, an attribute condition pins them. An authorization server takes the token as a JWT bearer grant. A gateway that we run does the verification itself. We chose the gateway, so signature handling is ours.

**Signature decisions.**

- Keys come from the JSON Web Key Set (JWKS) that Anthropic publishes at `https://identity.anthropic.com/agents/jwks.json`. Fetching it needs no authentication.
- ES256 is the only accepted algorithm. Any other `alg`, including `none`, is rejected.
- Signing keys rotate, so we never pin a single key. We select the key by the token's `kid` header, and an unknown `kid` triggers a JWKS refetch before we reject the token.

**Limits of the signature.** A valid signature and issuer prove only that Anthropic issued the token, since one issuer serves every Claude Tag organization. The gateway also checks audience, expiry and the subject (`sub`), which ties a token to our organization.

**Reference implementation.** We will study Anthropic's Python sample gateway, `https://github.com/anthropics/claude-tag-wif-gateway-sample`. It verifies the identity token and supports both styles of subject pinning, exact and by organization. It also includes offline tests.

**Logging.** Each request log entry holds the subject and our decision. The token never appears in it.